**Customer-managed encryption keys and Claude Fable 5.2 tool use**

Customer-managed encryption keys remove two options for an organization using Claude Fable 5.2: strict tool use (`strict: true` on a tool) and JSON outputs. Both are forms of structured outputs. Forced tool choice is no substitute, since Claude Fable 5.2 rejects it with a 400 error. In such an organization, leave out `strict`, write an explicit instruction naming the tool, validate the tool input in your own code, and keep this setting:

```text
tool_choice: {"type": "auto"}
```